Which Claude model can an application pick if it needs to continue stopped turns? One Haiku model qualifies, `claude-haiku-5-5`, and three Sonnet models do: `claude-sonnet-5`, `claude-sonnet-5-5` and `claude-sonnet-5-6`. The Opus choices are `claude-opus-4-8`, `claude-opus-5`, `claude-opus-5-5` and `claude-opus-5-6`. The remaining six are `claude-mythos-5`, `claude-mythos-5-1`, `claude-mythos-5-2`, `claude-fable-5`, `claude-fable-5-1` and `claude-fable-5-2`. These fourteen models are the ones supported by Resumable Messages, a beta feature of Claude Platform.